**Does the Market Researcher agent come with any guidance on picking axes for a 2x2 chart, or do I have to invent them every time?**

It includes a starting list. In Anthropic's GitHub repository anthropics/financial-services, the Market Researcher agent plugin has a competitive-analysis skill, and that skill contains a file titled "Frameworks Reference" at `references/frameworks.md`. The file lists common axis pairs for a 2x2 matrix, a grid that crosses two dimensions to form four quadrants. Five industries are covered: Technology/SaaS, Consumer/Retail, Financial Services, Healthcare and Industrial. Each industry gets two pairs, which makes ten in total. The full path is `plugins/agent-plugins/market-researcher/skills/competitive-analysis/references/frameworks.md`.